`anthropic.APIError` and `httpx2.TransportError` are the two errors that an interrupted Claude Messages API stream can raise in the Anthropic Python SDK. The first comes from an error event, or from a request that fails before streaming starts. The second comes from a dropped connection. `httpx2` installs with SDK version 1.0 and later; earlier versions use `httpx`. Here `...` stands for the `model`, `max_tokens` and `messages` arguments.

```python
import anthropic
import httpx2

client = anthropic.Anthropic()
partial = ""

try:
    with client.messages.stream(...) as stream:
        for text in stream.text_stream:
            partial += text
            print(text, end="", flush=True)
except (anthropic.APIError, httpx2.TransportError) as error:
    print(f"\n[interrupted: {error}]")
```